# Decision guide: where to handle each seat task in Claude for Government

Organization owners in Claude for Government often start at the **Seats** page, which reports how many seats the organization holds for each seat tier and how many of them users currently occupy. That page only displays information. Every change is made somewhere else, sometimes by someone else.

| You want to | Where or who |
|---|---|
| See seats held and seats in use, per tier | The Seats page |
| Move a user to a different tier | The Users page |
| Create a self-managed tier or edit one | The Tiers page |
| Change the number of seats the organization holds | A tenant administrator, or Seats on the Billing page (see below) |
| Give a tier to an **Unassigned** user (one with no seat) outside any mapped group | An organization owner, or a tenant administrator from the organization's admin view |

**Who changes the seat count?** The answer depends on billing. If your organization manages its own billing account, a Primary Owner makes the change using Seats on the Billing page. In every other case, ask a tenant administrator. The Seats control on the Billing page is distinct from the read-only Seats page.

**Will more seats take care of people without one?** Only partly. After seats are added, Claude for Government automatically seats **Unassigned** users who are in a directory group mapped to a tier. Users who are in no mapped group still need a person to choose their tier, as the last row of the table shows.